Exit status `3` from `axt-verify events FILE` means an event in the file was not yet covered by a published checkpoint of the Access Transparency transparency log (beta). The command has no later run to settle such an event, so it waits up to a minute for a covering checkpoint before giving up. Run it again later. When the same event comes back as not yet covered on two runs at least a day apart, handle it as a verification failure and escalate it as you would exit status `1`.